**Reference: tools in the LetsFG plugin**

LetsFG is a flight and hotel plugin in the Claude marketplace that, by its own description, works in 15 languages. Its listing illustrates this with the phrases "tanie loty," "vuelos baratos," "günstige Flüge" and "vols pas chers." The listing also names the plugin's tools. The groups below sort those names by subject.

**Flights**
- `search_flights`
- `search_flights_flexible_dates`
- `find_airports`
- `get_flight_results`
- `get_flight_details`
- `present_flight_options`
- `book_flight`
- `get_flight_booking`

**Hotels**
- `resolve_hotel_city`
- `get_hotel_results`
- `get_hotel_details`
- `present_hotel_options`
- `book_hotel`
- `get_hotel_booking`
- `cancel_hotel_booking`

**Destinations**
- `explore_destinations`
- `present_destinations`

**Preferences**
- `add_preference`
- `get_preferences`
- `remove_preference`

**Profile, payment and booking questions**
- `get_traveller_profile`
- `edit_my_details`
- `change_payment_method`
- `answer_booking_question`

The flight group has eight tools and the hotel group has seven. The remaining nine cover destinations, preferences and the traveller's account, which brings the total to 24. Several names come in matching flight and hotel pairs, such as `book_flight` and `book_hotel`, `get_flight_details` and `get_hotel_details`, or `present_flight_options` and `present_hotel_options`. Flights have two search tools, one of them named for flexible dates. The hotel group contains the listing's one tool named for cancellation, `cancel_hotel_booking`.